At a film post-production house, a developer sorts Claude callers into "people" and "machines" by keeping a hand-edited list of IDs, which goes stale whenever someone joins.

The beta Usage and Cost Analytics API on Claude Platform already labels each caller. With `group_by[]=actor`, every row's `actor` (the identity a request is attributed to) comes back as an object, and its `type` field says which kind of identity it is: user, service account, federated cloud identity, or API key. In the Python SDK, which sends the required beta header for you:

```python
client = anthropic.Anthropic()

rows = client.beta.organization.analytics.usage.list(
    starting_at="2026-09-01T00:00:00Z",
    ending_at="2026-10-01T00:00:00Z",
    group_by=["actor"],
)

for row in rows:
    print(f"{row.group.actor}: {row.usage.requests}")
```

The sorting code needs one more branch. A row with `actor: null` has no object to inspect, because it holds usage that can't be attributed to any identity.